**`FileWriteOutput` in the TypeScript Agent SDK**

`FileWriteOutput` is the result type of the `Write` tool in the TypeScript Agent SDK (`@anthropic-ai/claude-agent-sdk`). It reports the kind of write in `type`, along with `filePath`, `content` and `originalFile`. The `structuredPatch` field is an array of diff hunks. Two fields are optional: `gitDiff` and the boolean `userModified`.

```typescript
type FileWriteOutput = {
  type: "create" | "update";
  filePath: string;
  content: string;
  structuredPatch: Array<{
    oldStart: number;
    oldLines: number;
    newStart: number;
    newLines: number;
    lines: string[];
  }>;
  originalFile: string | null;
  gitDiff?: {
    filename: string;
    status: "modified" | "added";
    additions: number;
    deletions: number;
    changes: number;
    patch: string;
    repository?: string | null;
  };
  userModified?: boolean;
};
```